**Decision guide: what cold-start-interview does with an existing profile**

In Anthropic's claude-for-legal repository, the ai-governance-legal plugin keeps a team's practice profile at the config path `~/.claude/plugins/config/claude-for-legal/ai-governance-legal/CLAUDE.md`. Its setup skill, invoked as `/ai-governance-legal:cold-start-interview`, reads that file and picks a course of action from what it finds. The skill is intended for cases where the profile is missing or contains `[PLACEHOLDER]` markers, and for users who say "onboard me", "configure ai governance" or "set up ai governance plugin".

| State of the config CLAUDE.md | What the skill does |
|---|---|
| The file does not exist | Starts the interview |
| It contains `<!-- SETUP PAUSED AT: -->` | Greets the user and offers to resume from that section |
| It has `[PLACEHOLDER]` markers and no pause comment | Treats the template as never completed, and offers to start fresh or resume where the placeholders begin |
| It is populated, with no placeholders and no pause comment | Treats the plugin as already configured and skips, unless `--redo` is given |

**Do you want to replace a finished profile?** Pass `--redo`, which runs the whole interview again and overwrites the file. Without that flag, the skill must get confirmation before overwriting a populated profile.

**Did you configure the plugin under the old location?** A profile may sit at the old cache path `~/.claude/plugins/cache/claude-for-legal/ai-governance-legal/*/CLAUDE.md`. If that copy is populated, meaning it has no `[PLACEHOLDER]` markers, and nothing exists at the config path, the skill copies it to the config path and tells you what was migrated.